**Phoenix by HG Insights: how many tools, and what are they called?**

Phoenix by HG Insights, a business-to-business data plugin in the Claude marketplace, provides 15 tools. In the order that its listing gives them, they are:

1. `company_technographic`
2. `company_firmographic`
3. `company_search`
4. `company_intent`
5. `company_spend`
6. `company_cloud_spend`
7. `company_contracts`
8. `company_fai`
9. `company_operating_signals`
10. `company_install_time_series`
11. `company_gov_opportunities`
12. `company_gov_relationships`
13. `contact_search`
14. `contact_enrich`
15. `web_search`

The first 12 names begin with `company_`, the next two begin with `contact_`, and the last is `web_search`.